A mobile developer ran `export OTEL_RESOURCE_INCLUDE_HOST=1` in his terminal, but his laptop's name never appears in the team's Claude Code telemetry. He is on v2.1.326, the minimum version for the `host.name` and `host.id` attributes.

Two causes are worth checking. First, the variable may be `0` in a managed or user settings file. That `0` still applies when `1` is set in the shell or in a lower-precedence file. The fix is to change the `0` itself, and if it lives in managed settings, he has to ask his administrator.

Second, timing matters. Claude Code reads `OTEL_RESOURCE_INCLUDE_HOST` once at startup, so setting it while a session is running does nothing for that session. After correcting the value, he needs to start a new session.